A developer at a shipping broker writes the tooltip for "session" in a usage portal and wonders why late-night work in one chat can show as two sessions.

On November 20, 2026, the Claude Enterprise Analytics API set a new rule for chats in Chat and Cowork unified. A session started the first time on a UTC day that Claude successfully ran a Bash command, created a file, or edited a file in the chat. It ended when that UTC day ended. A file edit before midnight UTC and another after it therefore fall in separate sessions, and a failed command starts none.

The tooltip needs a caveat. The change reached chats gradually, existing chats could switch later than new ones, and until then a chat followed the previous rule. The API did not show which rule a chat followed.